Darnell administers an AI agent for an engineering group, and teams have asked him to install about forty packaged workflows. He is thinking of rationing them to five, because he fears that advertising them all will crowd out the conversation.

With Agent Skills, the model starts a session with only the skill catalog, a list of each skill's name, description and optionally the path to its `SKILL.md` file. Each skill adds roughly 50-100 tokens to that catalog. Forty skills therefore come to about 2,000 to 4,000 tokens, and the catalog remains compact even with dozens installed. The full instructions of a skill are loaded only when that skill is activated. Darnell can budget with the per-skill estimate, multiply it by the number of skills, and install the workflows without a strict cap for the catalog's sake.